**Can I push an event straight into one thread of a Claude Managed Agents session? I figured thread events mirror session events.**

They mirror only the reading side. In the Python and TypeScript SDKs, session events have three methods and thread events have two:

```
client.beta.sessions.events.list
client.beta.sessions.events.send
client.beta.sessions.events.stream

client.beta.sessions.threads.events.list
client.beta.sessions.threads.events.stream
```

No `send` exists under `sessions.threads.events`. You can list and stream a thread's events, while the method for sending belongs to the session's events resource.

The Go SDK has the same split, with a different name for streaming: `client.Beta.Sessions.Events.StreamEvents` for a session and `client.Beta.Sessions.Threads.Events.StreamEvents` for a thread.